An architect who follows the AI Card project at github.com/Agent-Card/ai-card wants to know whether an entry in an AI Catalog could simply point at the description of a Model Context Protocol (MCP) server instead of duplicating it.

That question is open, and the MCP Server Card Working Group is the MCP group involved. Under cross-ecosystem coordination, the group is to give the AI Card effort a recommendation on how to interact with MCP Server Cards. The AI Card effort is external to MCP and is listed as a related group. The Working Group's charter describes an ongoing discussion on whether, and how, an AI Catalog can link directly to an MCP Server Card. The architect should treat direct linking as under discussion, since both the "whether" and the "how" are still part of that conversation.